**`completed` does not mean cleared**

`completed` in the Plugins API says that a plugin version's content scan finished, and two of its results still block the version. With `fail`, read `reason` for the main concern, then change the files and store a new version, or accept the concern by allowing the failed scan in claude.ai. With `unknown`, store a new version. Contact support if that version also reads `unknown` and you have nothing to change in the files.